`permission_denied` system messages and the `permission_denials` field report denied calls in a Claude Code run that uses `--permission-prompts none` with `--output-format stream-json`. The `--permission-prompts none` flag is meant for unattended runs and denies calls that still need approval unless a `PermissionRequest` hook allows them. Denials appear in the stream as `permission_denied` messages, and the final result message lists them in `permission_denials`.

```bash
claude -p "Apply the lint fixes" --permission-prompts none --output-format stream-json
```